A week after a logistics company launched Claude Cowork, its IT lead Fatima was answering direct messages all day: broken setups, access requests, people asking for more usage. Nobody knew where else to go.

Anthropic recommends four internal support channels for an enterprise Claude Cowork rollout:

- **A dedicated communications channel** for questions, tips and troubleshooting. Champions, the enthusiastic adopters who help their peers, should be active there daily during the first month.
- **Weekly office hours** with champions, where users bring real tasks and get live help.
- **IT helpdesk integration**, so that Claude Cowork issues route to the right team, separate from general claude.ai support if possible. Admins should go live with clear escalation paths for breakages and for access or usage requests.
- **Monthly user groups**, where teams that built useful skills or plugins present them to the broader organization.